Household income affects which federal tax bracket applies, and the effective rate may differ from the bracket used in an estimate. For those reasons, a 22% federal bracket applied to a fictional sole proprietor's adjusted net income is marked as an assumption to confirm with an accountant. This flagged 22% figure belongs to the quarterly estimated tax example included with tax-season-organizer, a skill in the Small Business plugin that Anthropic publishes.